**Our company buys cloud services through AWS and Google Cloud. Can I start a Claude Managed Agents session from there, or only through api.anthropic.com?**

You can use any of the three. The beta Create Session endpoint, POST `/v1/sessions`, is reachable at `https://api.anthropic.com`, through Claude Platform on AWS, and through Google Cloud (Anthropic managed).

In Anthropic's curl examples, most of the request carries over unchanged. All three send the same JSON body (`agent`, `environment_id`, `initial_events`, `title`) and the same three headers: `Content-Type: application/json`, `anthropic-version: 2026-10-21` and `anthropic-beta: managed-agents-2026-04-01`.

Two things change per platform: the URL and the authentication. The Anthropic host takes `Authorization: Bearer $ANTHROPIC_API_KEY`, Claude Platform on AWS uses AWS SigV4 signing, and Google Cloud (Anthropic managed) takes a Google Cloud access token as the bearer token.